Priya maintains a claims-processing service written in C# that calls Claude through the `Anthropic.Foundry` package, the Foundry package of the Anthropic C# SDK. Her dependency bot opened a pull request moving the package from 0.8.0 to 1.0.0, and she wants to know whether she can merge it unread, as she does with minor bumps.

She should review it first. Version 1.0.0 of `Anthropic.Foundry`, released on 2026-10-21, added support for the new API version 2026-10-21, and that change was marked as breaking. It was both the release's listed feature and its listed breaking change. A team that needs API version 2026-10-21 from the Foundry package looks to 1.0.0, and Priya should run her service's tests against the upgrade before merging it.